# One rule and three exceptions for key reach

Claude Enterprise arranges organizations in two levels. An organization normally belongs to a parent organization, and one parent can hold several organizations, called linked organizations. *Reach* is the set of organizations that an Enterprise Admin API key's scopes (its permissions) act on.

**The rule.** A key is created in an organization, and most scopes act there and nowhere else. Three families of scope can go further, each for its own reason.

**Exception 1: group scopes, because of who owns groups.** `read:rbac_groups` and `write:rbac_groups` act on groups. Groups are the parent organization's property, shared among its linked organizations, so they aren't confined to one organization in the first place.

**Exception 2: Compliance API scopes, because of where the key is created.** On a new key, scopes such as `read:compliance_activities` cover all linked organizations only if the key is created at admin.claude.com. These scopes work only while the Compliance API is on.

**Exception 3: the audit scope, on some keys.** `read:org_audit` is a read-only scope that only the primary owner can put on a key. A newly created key with it follows the rule and stays inside its own organization. For a key with this scope that does reach all linked organizations, the reach differs by API:

| API | Linked organizations it can read |
|---|---|
| Compliance API | Every one |
| Plugins API | Those that have access to the Plugins API |